**Our security team wants to review the IAM roles Anthropic would get before we connect an S3 bucket for Enterprise Frontier Safeguards. Is the published YAML the thing we'd run?**

Review it, but don't run it. The published copy of the CloudFormation template `customer-bucket-setup.yaml` for Enterprise Frontier Safeguards (EFS) is for reading only. It carries the placeholder `o-xxxxxxxxxx` where Anthropic's AWS organization ID belongs, so a setup made from it fails "Test setup". Deploy the file that the Claude Console gives you instead.

For the review, the template creates three kinds of things: a single S3 bucket for retained data, transcripts and review files, the KMS key that encrypts that bucket, and seven IAM roles that Anthropic assumes. The copy shows each role's full policy.